An outsourced bookkeeper is setting up a new client in Tres Finance and is unsure of the order of work: whether to check balances first, fetch data first, or add addresses first.

The TRES Finance plugin for Claude Code lays out the customer onboarding flow in three steps, each with its own skill:

1. `tres-wallets-upload` registers the wallets in Tres.
2. `tres-data-collection-commit` runs the commit, the data-collection step, so that Tres actually fetches the on-chain state.
3. `tres-asset-balance-validation` cross-checks the collected balances against DeBank.

The commit skill is therefore the second step, between upload and validation. The order follows from what each step needs: a commit has nothing to collect until at least one wallet is onboarded, and validation works on the balances that the commit collected.